**So I clicked something in a widget from my local MCP server, a permission prompt came up, I went to get coffee, and when I came back the call had been refused. What happened?**

The prompt most likely timed out. In Claude Desktop on 3P, when the MCP App widget of a local server that you added (under **Settings > Developer** or as an extension) calls a tool that your organization's settings set to `ask`, version 20.3155.0 or later asks you about each call. If you don't allow the call within 45 seconds, Claude Desktop refuses it.

A colleague on a version earlier than 20.3155.0 would see no prompt at all for such a tool, because those versions refuse the widget's call without asking.